Streak badges are the centerpiece of an intranet widget at a grocery cooperative: use Claude five days in a row and a badge appears. A backend engineer complains that his streak broke on a day when he did open a coding session, although no tool ran and he touched nothing in git.

The widget relies on the Claude Enterprise Analytics API, and its definition of an active user explains the gap. A Claude Code session, local or remote, counts only when it is associated with the Claude Enterprise organization and included tool use or git activity. His session had neither.

Two other routes each qualify a user for the day without any Claude Code activity: sending at least one chat message in Claude, or having at least one Cowork session with tool use or message activity. The developer can print these three conditions in the widget's help text.